Corrupted files and rendering issues are the two risks that a reader runs by skipping parts of a tutorial on building Word documents from JavaScript or TypeScript, according to the warning at its top. For that reason it asks to be read in full before any work begins. The tutorial covers the `docx` library and is called "DOCX Library Tutorial". It belongs to the docx skill of the Resume Generator demo in Anthropic's claude-agent-sdk-demos repository, at `resume-generator/.claude/skills/docx/docx-js.md`.